**A connector that is authenticated but off for this chat**

A connector can be authenticated and still switched off for the chat in progress. In `ListConnectors` entries that state shows as `connected: true` alongside `enabledInChat: false`, and the instructed response is to let the advisor know it can be enabled in that chat. When `connected` is missing or `null`, the state is unknown and should not be called disconnected. The estate-and-tax-brief skill in Anthropic's Claude for Financial Advisors plugin sets these rules and has Claude go by `enabledInChat` in place of `connected`.